**Why a Slack incoming-webhook URL can't be vaulted**

Endpoints that carry their secret in the URL path, such as Slack incoming-webhook URLs, can't be vaulted in Claude Managed Agents. The sandbox holds an opaque placeholder, and the swap for the real value happens at egress, in request headers and body only, for the credential's allowed hosts only. Header-based auth works instead: for Slack, a bot token in `Authorization` via `chat.postMessage`. The credential type with these rules is `environment_variable`, keyed by `secret_name` (the variable's name) and not yet available on self-hosted sandboxes.